A deputy general counsel suspects that what his team says it accepts in contracts differs from what it ends up signing. He wants a review tool's setup to reflect the real deals.

In Anthropic's anthropics/claude-for-legal repository, the commercial-legal plugin's cold-start-interview skill addresses this with seed documents, which include 5-10 recent signed agreements that the team provides. The skill tells Claude to read them and extract the actual playbook positions, meaning the contract positions the team really takes. It also tells Claude to "Note deltas between stated positions and what was signed." If an answer in the interview differs from the signed agreements, that gap is something Claude is instructed to record. This fits the skill's aim of learning how this particular team does commercial contracts. He begins with `/commercial-legal:cold-start-interview` and supplies the agreements when asked.